A 403 on the system that monitors IP allowlist changes deserves an alert, because a write through the Claude Admin API (beta) can block that system along with any other. The monitor in question is whatever reads the record of ranges that requests add to or remove from the list. That record is the Activity Feed, which exists for this purpose only if you set up the Compliance API. Lacking it, a Claude Console organization can't look up who made a change to its list.